**Q: I've done plenty of launch reviews. My assumption is that the "What If the Stress-Tester Built This" plugin only estimates how bad a failure could get and says nothing about stopping it. Correct?**

No, the review is described as covering both. According to its Claude marketplace listing, the "What If the Stress-Tester Built This" plugin gives a plain-verdict review when asked to have the Stress-Tester take a look. That review covers the damage in numbers and the feedback loop that grows the damage, which is the part you expected. It also covers a circuit breaker with a trip point, bad-day rules written while calm, the plain honest check first, and who holds the stop.